In a pub-quiz writing tool, a host's long chat with Claude Opus 5.6 hit a safety classifier on one question. The app told the model that its response had been stopped, and the host moved on to a round about film soundtracks. That harmless follow-up also came back with `stop_reason: "refusal"`.

The history explains it. A conversation that keeps the refused request can be refused again, even after Claude Opus 5.6 has been told about the refusal in a `user` message. This can continue until the conversation's context is reset.

The developer has two things to build. One is a context reset, so that later turns no longer carry the refused request. The other is an optional fallback that retries a refused request on another model. Telling the model about the stop is no substitute for the reset.